# Worked example: round 4 of a /math-proof:siege run with a raised goal

Suppose a `/math-proof:siege` run (math-proof plugin for Claude Code) uses the default settings ESC_ROUND = 4, WAVE = 4, WAVE_DEEP = 10 and MIN_ROUNDS = 4, and its run directory DIR is `/home/user/math-proof-run`. The run has reached round 4.

**Choosing the cap.** Rounds before ESC_ROUND allow WAVE queries, and later rounds allow WAVE_DEEP. Round 4 is the escalation round, so the cap is 10. That number goes into the judge's plan brief and must be repeated in the check command. Using 4 here would silently drop part of the wave.

**Running the check.** The arguments are DIR as an absolute path, then round, cap, MIN_ROUNDS and attempt:

```
python3 ${CLAUDE_SKILL_DIR}/scripts/ledger.py check /home/user/math-proof-run 4 10 4 1
```

The script appends the round's numbered lines to DIR/ledger.md and prints one line starting with WAVE, CONCLUDE, RETRY or TAIL. A malformed command would print `ERROR:` instead, and the corrected rerun would still be attempt 1.

**Handling the goal change.** Say the verdict is WAVE and the judge's reply contains a sentence beginning "Goal change: raised", because the earlier goal was proved and a more significant one was set. The skill first copies the file or files holding the earlier proof to DIR/result-so-far.md, overwriting any previous copy. Claude is then to quote the sentence to the user, ending with "the proved result so far is in DIR/result-so-far.md", and to record the same line in state.md. The line travels with the next tool call, as text alone would end the turn.

The copied file serves a user who stops the run at this point. No later step reads it, and proof.md is still the deliverable. Had the problem fixed its claim, no raise could occur and the file would never be written.